**Q: I keep seeing "Ruby LSP" among the Claude marketplace plugins. What is it, exactly?**

Ruby LSP is a plugin in the Claude marketplace, described in its listing as a "Ruby language server for code intelligence and analysis." It integrates the Ruby Language Server into Claude Code, which gives Claude Code code intelligence and analysis for Ruby projects. In practice that means features such as go-to-definition, hover documentation, code completion and diagnostics.

The plugin is built on Shopify's open-source Ruby LSP implementation, so the language server underneath comes from that project. The plugin's role is to bring the server into the Claude Code workflow.